The night before a demo, the developer of a carpool-matching service finds that `openid-client` v5 refuses the token returned after a Claude account login. The token's header shows an `alg` of ES256, while the library expects RS256. That header is normal for Sign in with Claude (beta): Anthropic signs an app's ID tokens with ES256 until the app is switched to RS256 in the Claude Console. With `openid-client` v5, the expected algorithm is set in the client's metadata, where the developer adds this entry:

```js
id_token_signed_response_alg: "ES256"
```

After that, the library accepts the ES256-signed ID tokens. Setting the library to ES256 is the first fix to use whenever the library can verify ES256, ahead of switching the app to RS256. The entry changes only what `openid-client` v5 accepts.